An existing integration for a bike rental kiosk is fixed to run Claude Opus 5 without thinking, and the team cannot change that. Occasionally a booking call shows up as text on screen and never runs, or internal markup slips into a reply. The developer drafted a patch that reads "never print thinking tags."

For integrations that must keep thinking disabled, one combined instruction mitigates both artifacts:

```text
When you use a tool, you may say a brief sentence first. If no tool can express what the user asked for, say so instead of guessing. Do not include internal or system XML tags in your response.
```

It gives Claude Opus 5 permission to speak before a tool call, an alternative to forcing a call when no tool fits, and a general rule against internal tags. The drafted patch should be dropped, because calling out thinking tags by name is less effective than the general form.